# Decision guide: is delegated access enough for someone who needs Claude Enterprise smart reports?

Smart reports show how an organization uses Claude. By default, Primary Owners, Owners, Admins and custom roles with analytics view access create and view them. Delegated access is a second route, meant for team leads and department heads who shouldn't have to become admins.

**The person is already an admin or owner.** No delegation is needed, because admins and owners can always run reports.

**The person needs reports on their own teams.** Delegation fits. You assign groups, departments or cost centers, and the **People in scope** menu under "New report" offers only those. All start selected, and the delegate can narrow them.

**The person needs to pass results along.** Delegation fits here too. Delegates share their reports with other members of the organization and download them the same way admins do.

**The person needs a company-wide report.** Delegation doesn't fit. Delegates never get a whole-organization option and can't go outside their assigned scope.

**The person needs to browse colleagues' reports.** A delegate sees only **Smart Reports** in **Analytics**, and the **Your reports** list holds only what they ran. Other people's reports are visible to them only when shared.

**The person needs to tidy up or administer.** Delegates can't rename, archive or delete reports. They also can't open **Manage access** or change who can run reports.

**You hope to gain report capacity.** Delegation adds none. Delegates' reports count toward the organization's monthly smart reports limit and fall under the same limit on reports running at once.